Whether Claude wants a new shell or a command executed, the Python handler for the Claude API bash tool replies in the same shape:

```python
{"type": "tool_result", "tool_use_id": content.id, "content": result}
```

Only `result` differs, where `content` is a `tool_use` block named `bash`. With `restart` set in its input, the handler calls `bash_session.restart()` on the persistent shell and uses the text "Bash session restarted". Without it, `result` is whatever `bash_session.execute_command` returns for `content.input.get("command")`. Every such block gets one reply, and the replies go together into the next `user` message as `tool_result` blocks.